**Writing out a tool for a fixed MCP list**

If a Model Context Protocol (MCP) server called `google-calendar-mcp` lists a tool as `search_events`, a pinned copy identifies that tool as plain `search_events`, with nothing from the server's name attached. The copy also carries the tool's description and its input schema. In a Messages API request to the MCP connector, with the `mcp-client-2026-09-15` or `mcp-client-2026-11-21` beta header, those values go in the `name`, `description` and `input_schema` fields of an entry in the `mcp_toolset`'s `tools` array.